The human side of a project can be harder than the engineering, and Andrew Baker reported exactly that about one rebuild, saying his bank had not been braced for it to succeed. In that project, one engineer using Claude Code took internet banking to staff pilot, and six engineers then hardened the build for a November 2026 release. Baker is Group CIO of Capitec, the South African bank that ran it.